The tracking value is created, sent and forgotten. In the screening server at a musical instrument retailer, the response code returns a `reference_id` with its decision on a staff request to Claude, while the database row keeps only the outcome and a timestamp.

That omission breaks later lookups. The server belongs to Inference hooks, offered only to Claude Enterprise organizations: Anthropic sends governed requests to this AI security server and receives allow or deny verdicts. The `reference_id` comes from the server, and Anthropic attaches it to the `inference_hooks_request_denied` activity that it records in the Activity Feed for each denial. Joining those activities to the retailer's own records relies on the value existing on both sides.

The fix is to add a column and save the `reference_id` alongside every verdict the server returns, in a record keyed on the delivery's `webhook-id` header.